**Worked example: a Sources & Uses header inside Excel with the lbo-model skill**

Suppose Claude is running inside Excel as an Office Add-in and following the lbo-model skill, the leveraged buyout (LBO) template skill in the model-builder plugin of Anthropic's anthropics/financial-services repository. In this environment the skill calls for Office JS directly, through `Excel.run(async (context) => {...})`, and rules out Python/openpyxl.

**1. The header.** The title spans A7 to F7. Merging first and then setting `.values` on the merged range would throw `InvalidArgument`, since the range still reports its original dimensions. The text therefore goes into the top-left cell alone, and the merge and formatting follow:

```js
ws.getRange("A7").values = [["SOURCES & USES"]]
ws.getRange("A7:F7").merge(); ws.getRange("A7:F7").format.fill.color = "#1F4E79";
```

Dark blue `#1F4E79`, paired with white bold text, is the default fill for section headers.

**2. A calculation.** Anything calculated goes through `range.formulas`, never `range.values`:

```js
range.formulas = [["=B5*B6"]]
```

Excel recalculates it natively in the live workbook, so no separate recalc step follows.

**3. Font color.** The formula uses an operator, so `range.format.font.color` is set to black (000000). A typed input would be blue (0000FF), a direct same-tab link such as `=B9` would be purple (800080), and a cross-tab link such as `=Assumptions!B5` would be green (008000).

**4. Remaining fills.** The formula cell stays white with no fill. By default, column headers are light blue `#D9E1F2` with black bold text, inputs are light grey `#F2F2F2` or white, and key outputs such as IRR, MOIC and Exit Equity are medium blue `#BDD7EE` with black bold text. These defaults give way when the user or template specifies other colors.